**We run several Claude Managed Agents. How do I see which agent is consuming the most tokens?**

Use the Claude API's beta token usage endpoint, `GET /v1/organizations/analytics/usage`, with `group_by[]=agent_id` to get values per agent:

```
GET /v1/organizations/analytics/usage?starting_at=2026-03-01T00:00:00Z&group_by[]=agent_id
```

Three filters narrow a report to Managed Agents sessions. `agent_ids[]` keeps usage from sessions of specific agents. `deployment_ids[]` keeps usage from sessions that specific deployments started. `environment_ids[]` keeps usage from sessions that ran in specific environments. The latter two have their own breakouts, `group_by[]=deployment_id` and `group_by[]=environment_id`.

Rows are ordered by `total_tokens` in descending order by default, so the heaviest usage comes first. You need an API key with the `read:analytics` scope or an Admin API key.